Spend logging by group is a Claude apps gateway feature that shows what each team or project spends. You choose a group that your identity provider (IdP) sends for the team's members and set it in their Claude Code settings. From then on the gateway logs that group alongside the tokens and cost of their requests. The feature leaves caps, pooled budgets, and routing as they are. It requires Claude Code v2.1.327 or later on every gateway replica and on developers' machines.